**How Admin API requests for EFS customer-owned storage are authenticated**

Enterprise Frontier Safeguards (EFS), which is in beta, can keep a workspace's Sealed Safety Data in a bucket in your own cloud account. This arrangement is called customer-owned storage. When you set it up on Google Cloud Storage through the Admin API, two requirements apply to the credential on every request. The credential must be an access token with the `org:admin` scope, and the account behind that token must hold the admin role. The scope describes the token and the role describes the account, so check both.

With cURL, you write the headers yourself. Each request carries the token as a bearer credential, plus a version header and a beta header:

```bash
-H "authorization: Bearer $ANTHROPIC_AUTH_TOKEN" \
-H "anthropic-version: 2026-10-21" \
-H "anthropic-beta: efs-2026-10-01"
```

The first line reads the token from the `ANTHROPIC_AUTH_TOKEN` environment variable and sends it in the `authorization: Bearer` header. The second sets `anthropic-version` to `2026-10-21`. The third names the EFS beta, `efs-2026-10-01`. All three lines belong on every cURL request in the setup, including the ones that attach or detach storage on a workspace.

The access token is short-lived. Setup includes a stage in which you create the bucket with Terraform, so a token that worked when you registered the bucket may no longer work when you return to activate it. If a request comes back with a 401 error, get a new token, put it in `ANTHROPIC_AUTH_TOKEN`, and send the request again with the same headers.